**Credential protection in Claude Code cloud sessions**

Credential protection, one of the security controls in Anthropic-hosted Claude Code cloud sessions, keeps GitHub credentials out of the virtual machine (VM) where the session runs. Anthropic stores those credentials encrypted on its servers. The VM receives only a short-lived credential scoped to that one session. When the session talks to GitHub, the traffic passes through an Anthropic proxy, which attaches the GitHub credential on the server side.